**Test plan: resilience of a Rust client for Claude Managed Agents sessions**

*Scope.* The component under test follows one session through the beta Managed Agents methods of Anthropic's Rust SDK. It holds `events`, obtained from `client.beta().sessions().events()`, and reads the session's server-sent events (SSE) stream with `stream.try_next()`.

**Case A: connection cut during a turn.** Interrupt the connection while the agent is still working. The client passes if it treats the turn as unfinished and performs a lossless stream reconnect, in this order:

1. Open the stream again with `events.stream(&session.id)`.
2. Read the session's history with `events.list(&session.id).auto_pager()`.
3. Process the events that it has not yet handled.

**Case B: no repeats after catch-up.** Let the client print three agent messages, then cut the connection as in case A. After recovery each message must appear once. The comparison is made on event IDs: an event whose ID the client has already handled is skipped when the history returns it again.

**Case C: slow custom tool.** A custom tool is one that the client executes on the agent's behalf. Replace one with an async stub that waits a long time. The client passes if it keeps reading events during the wait, which requires the tool to run in `tokio::spawn`.

**Case D: blocking tool.** Repeat case C with a stub that blocks its thread. Blocking code has to go into `spawn_blocking`, and the loop must stay active as before.

**Case E: unanswered approval.** Trigger a tool call whose `evaluated_permission` is `Ask` and leave the prompt open. Approvals get the same treatment as slow tools, so the loop must go on consuming the stream while the decision is pending.